**Swapping your workers' key without losing work in progress**

Keeping sessions alive through a key change means leaving the old key unrevoked until nothing depends on it. On a self-hosted Claude Managed Agents server, a revoked environment key earns a worker a `401` error, and the worker abandons its current session. For a key that you created yourself, start by issuing a second key for the same environment with `cma-server-admin mint-key`. Next, put that key in `ANTHROPIC_ENVIRONMENT_KEY` for every polling process and restart them all. Only then run `cma-server-admin revoke-key` against the old key.